**Came back from lunch to 401s in my `ant` CLI admin shell. Do I have to go through the browser sign-in again?**

Try the cheaper fix first. The token that you exported into `ANTHROPIC_AUTH_TOKEN` is short-lived, and nothing renews it inside that variable. Rerun the export:

```bash
export ANTHROPIC_AUTH_TOKEN=$(ant auth print-credentials \
  --profile admin --access-token)
```

`ant auth print-credentials --profile admin --access-token` prints the `admin` profile's access token and gets a new one if the old one has expired. Only if requests still return 401 do you need to sign in again. Repeat the same `ant auth login` command that you used originally, whether that had `--admin` or `--scope "org:admin"`, and then run the `export` once more.